`key = (name, page, detail)` defines how narrow a remembered approval is in Anthropic's example `confirm` callable for the browser toolset (beta, Python SDK). The tuple holds the member name, the page URL and the escaped input.

```python
key = (name, page, detail)
if key not in granted and ask_user(question):
    granted.add(key)
return key in granted
```

`granted` is a set of approved keys, and `ask_user()` is your own prompt function. An identical call on the same page passes silently the second time. Changing the input or the page yields a new key, so the person is asked.